# MCP servers across Claude Code surfaces

An MCP server supplies Claude Code with tools beyond its built-in set through the Model Context Protocol. The `claude mcp` commands are the CLI's way of managing these servers, but the capability is not limited to the terminal. Every Claude Code surface can connect to MCP servers, and the route differs from one surface to another.

In the Claude Code desktop app, servers are added through the Connectors UI. VS Code can connect to MCP servers as well.

Cloud sessions follow two rules. Outside a project's threads, the configuration travels with the code: you commit a `.mcp.json` file to the repository, and a session with one repository loads it. Cloud threads in a project work differently and use your claude.ai connectors instead.

Those connectors also reach the terminal. A connector added at claude.ai/customize/connectors loads automatically in the Claude Code CLI when you sign in with the account that holds it.

The Claude Desktop chat app needs particular care because its name resembles that of the Claude Code desktop app. It is a separate app from Claude Code, and it keeps its servers in `claude_desktop_config.json`. On macOS or WSL, one command copies those servers into the Claude Code CLI:

```bash
claude mcp add-from-claude-desktop
```

A person who uses several surfaces might therefore rely on a committed `.mcp.json` for single-repository cloud sessions outside project threads, on claude.ai connectors for project threads and the CLI, and on the copy command for servers first set up in the chat app.